A solo developer has finished a folder of instructions that teaches Claude to work with her recipe-planning service. She wants strangers to find it and install it, and she is about to drop an explanatory file inside the folder.

Anthropic's "The Complete Guide to Building Skills for Claude" recommends starting the distribution of a skill like hers by hosting it on GitHub. The guide asks for three things: a public repo for open-source skills, a clear README with installation instructions, and example usage with screenshots.

It also warns about where the README goes. That file is for human visitors and is separate from the skill folder, which should not contain a README.md. The developer therefore keeps the README in the repository, outside the skill folder, and adds her installation steps and screenshots for people who visit the repo.